By default, when a thread or the project conversation in a Claude project stops because it hit a usage limit, it continues on its own after that limit resets. To change this, open **Project settings**, go to General, and turn off **Continue threads automatically when usage limits reset**. A project is one conversation where Claude runs a thread per task; the feature is a public beta for Pro, Max, Ultra, Team, and Enterprise.